A holding company has dozens of subsidiaries and partners, each with its own Claude organization. The infrastructure administrator pastes all their IDs into the proxy's header field, and the list is longer than the platform accepts on one line. Dropping some subsidiaries isn't an option.

Tenant Restrictions, the network allowlist for Claude Enterprise plans and Console organizations, let her split the list across numbered continuation headers. She appends `;n=K` to the value of the base `anthropic-allowed-org-ids` header, where K is the total number of header lines. The remaining UUIDs go in `anthropic-allowed-org-ids1` through `anthropic-allowed-org-ids{K-1}`:

```
anthropic-allowed-org-ids: <org-uuid>,<org-uuid>,...;n=K
anthropic-allowed-org-ids1: <org-uuid>,<org-uuid>,...
...
anthropic-allowed-org-ids{K-1}: <org-uuid>,<org-uuid>,...
```

Two limits apply: at most 10 header lines (K ≤ 10), and at most 500 organization UUIDs across all lines combined. The proxy has to send every line it declares.